Seeing **Beta token** on a tunnel's page in claude.ai tells you something about that MCP tunnel's origin, and so does a **Beta** badge or a missing **Connect tokens** section. Any one of these signs means that the upgrade guidance is your starting point for Claude Enterprise tunnel maintenance, unless a credential has leaked, in which case the leak response goes first. The signs identify a research preview tunnel.